**Q: A teammate told me the Zoom plugin groups Meeting SDK problems into four categories and that you're meant to choose only one. True?**

Your teammate is right. The fifth step of the Meeting SDK triage intake, in the partner-built Zoom plugin for Claude, says "Pick one bucket" and offers four: signature/auth, web environment, UI/customization, and media. Each bucket comes with typical phrases. "Invalid signature" belongs to signature/auth, "Joining meeting timeout" to web environment, "remove buttons" to UI/customization, and "no audio/video" to media. The person triaging matches the developer's complaint to one of these four before moving on to the reproduction steps and logs.